**I'm new to building for Claude. What can go inside a plugin, and why would I bother making one?**

A plugin for Claude can hold skills, MCP servers, hooks, LSP servers and specialized subagents, all packaged in one easily consumable distribution method. Two of those deserve a quick definition: MCP (Model Context Protocol) servers expose an external system's tools and data to an agent, and skills teach the agent how to use such tools to accomplish real work. As for why, Anthropic's April 22, 2026 post on MCP calls this approach "the best way to unify multiple context providers with minimal friction." If you have several of these pieces that belong together, a plugin lets you deliver them as one unit.